A bookkeeper takes on a client whose holdings are scattered: some on Arbitrum, some on Solana, a little on Osmosis, and some on Tron. Before relying on Claude for lookups, he needs to know whether a single plugin reaches all four places.

BlockchainQuery, listed in the Claude marketplace, supports six protocols, meaning families of networks. The first is EVM, which includes Ethereum, Arbitrum, Base, Polygon, Optimism and 35+ more. The second is Solana. The third is Cosmos, which includes Osmosis, Pocket, Akash and 10+ more. The remaining three are Sui, Near and Tron. Matching the client's list against these, Arbitrum falls under EVM, Osmosis falls under Cosmos, and Solana and Tron are each supported protocols in their own right. All four are therefore within the 60+ networks that BlockchainQuery reaches.